**Q: We keep everything in GitLab. If our Claude organization marketplace references plugins in other private GitLab projects, will the sync be able to fetch them?**

It can, if the host and source type match. In a synced marketplace on a Claude Team or Enterprise plan, a plugin source of type `url` or `git-subdir` in `marketplace.json` may be private when it lives on the same GitLab host as your marketplace repository.

On gitlab.com there is an extra requirement: the source must also sit under the same top-level group or user namespace as the marketplace repository. A private gitlab.com project under a different top-level group doesn't qualify. It would be fetched without credentials, which only works for a public repository.